**Why a split-pane teammate may not start in Claude Code**

Deny rules given on the lead's command line have to reach each split-pane teammate in a Claude Code agent team, and they travel on that teammate's own command line. When one rule would be read differently on the teammate's side, Claude Code doesn't launch the teammate. The resulting error proposes two remedies before you retry: remove the rule, or move it to `permissions.deny` in settings. It begins `The deny rule "<rule>" cannot be handed to a teammate intact, so the teammate was not started`.